**Q: I'm an engineer, and legal asked me to try `/ip-legal:oss-review` from claude-for-legal. Will it just dump a list of licenses on me, or does it say what to do about them?**

It goes further than a list. The `oss-review` skill in Anthropic's `ip-legal` plugin classifies dependencies by license family and maps the resulting obligations to the deployment model, meaning how the code will be delivered. It flags packages whose license is unknown, along with non-OSI packages posing as open source. It then recommends actions drawn from five options: comply, replace, remove, seek legal review, or seek commercial license. All of this arrives as a memo written so that a lawyer, or an engineer with attorney access, can act on it.